# Problem set: token and pixel limits on Claude Opus 5.6

All four problems concern a Messages API application moving from Claude Opus 4.6 to Claude Opus 5.6. The tokenizer and image figures also hold when starting from Claude Opus 4.5 or 4.1.

**Problem 1.** A report measured 20,000 tokens on Claude Opus 4.6. What upper figure should you plan for?

*Solution.* The same text can take up to about 35 percent more tokens, so plan for roughly 27,000. Add headroom to `max_tokens`, compaction triggers and cost estimates, and confirm client-side estimates with token counting.

**Problem 2.** Code that rescales bounding-box coordinates contains these application constants. Correct them.

```python
LONG_EDGE_PX = 1568
VISUAL_TOKENS = 1568
```

*Solution.* High-resolution support is automatic on Claude Opus 5.6, and the lower limits can give wrong point or bounding-box coordinates.

```python
LONG_EDGE_PX = 2576
VISUAL_TOKENS = 4784
```

**Problem 3.** The application only needs to tell cats from dogs, but it uploads full-resolution photos. What happens to cost?

*Solution.* Each photo can use about three times as many tokens, which matches the ratio of 4,784 to 1,568. Downsample, since this task gains nothing from the detail.

**Problem 4.** Requests can trigger compaction (beta), in which the model writes a summary, and they set `max_tokens` to 8,000. Is that enough at `high` effort? At `max` effort?

*Solution.* Neither. Claude Opus 5.6 writes long summaries, and a low limit can leave one cut off or missing. Use at least 16,000 at `high`, and at least 64,000 at `xhigh` or `max`.